**Can I force Claude to reply with just one token?**

Yes. Set the `max_tokens` parameter to 1 in your API request:

```json
"max_tokens": 1
```

This limits Claude's response to a single token. The technique appears in the evaluation set of the Claude Cookbook guide "Retrieval augmented generation" (July 2, 2024), which was built from the Claude documentation of that time. In the guide's recorded run, the reference answer placed the parameter in "the request" and the generated answer said "request body". The Claude 3.5 Sonnet judge counted both as the same method, since each used `max_tokens` with the value 1.